# Worked Example: Reviewing Northwind with Claude Cowork

An operations lead needs a go/no-go on a vendor called Northwind, along with any required mitigations. In Claude Cowork, a vendor risk review like this is estimated at 10 minutes.

**Gathering inputs.** She moves four files into one folder on her machine, `Vendors / Northwind / risk-review`:

```
northwind-soc2-type2.pdf
security-questionnaire.xlsx
northwind-dpa-and-msa.docx
vendor-risk-framework.pdf
```

These are the vendor's SOC 2 report, its questionnaire responses, the DPA and MSA (the data processing and master services agreements), and her company's risk framework. In the Claude desktop app she gives Claude access to the folder.

**Writing the request.** Her prompt names the SOC 2, questionnaire, DPA and MSA in one sentence. That wording has Claude read security evidence and contract terms side by side, so a weak control and an absent contract clause are reported as a single finding. She also writes "against our risk framework", which ties the vendor's tier and the verdict to her company's thresholds for data sensitivity and access.

**Collecting output.** Claude writes the scored memo and the mitigation list into the same folder it read from.

**Keeping the method.** She spends a few minutes telling Claude her deal-breaker controls and memo format, then asks:

```
Make what we've done in this task so far into a skill called /vendor-risk.
```

She reviews the skill and saves it if Claude hasn't already. From then on, `/vendor-risk` runs with her standards.